The Plotly Cloud plugin for Claude starts from a description: the user says what dashboard or data app they want. According to the plugin's marketplace listing, Claude then does three things. It writes the code, it deploys that code to Plotly Cloud, and it returns a live URL. The listing states that the user can open and share this URL "in seconds."